A test engineer at a travel startup, Noor, is writing cases for backup-model behavior. She needs the full list of situations in which a backup ignores the request's thinking mode and goes with its own.

In the Claude API's beta Messages API, backups are entries in the `fallbacks` list on `/v1/messages`. With the `server-side-fallback-2026-07-01` beta header, a fallback attempt uses the thinking `type` that the entry's `model` uses when a request leaves out `thinking` in three cases:

- The entry omits `thinking` and the model doesn't support the request's thinking `type`. The exception is `between_tools`, which falls to `disabled` where the model supports that.
- The entry omits `thinking` and the request doesn't set `thinking` either.
- The entry sets `thinking` to `null`.

```json
{ "model": "<substitute model>", "thinking": null }
```

The request's `thinking.display` still applies where the model allows it.